**Seventeen computer tool-use block types in the Claude Messages API**

Seventeen block types represent computer tool calls in the Claude Messages API. Key, HoldKey and Type open the list. CursorPosition, MouseMove, LeftMouseDown and LeftMouseUp follow, then LeftClick, LeftClickDrag, RightClick, MiddleClick, DoubleClick and TripleClick. Scroll, Wait, Screenshot and Zoom close it. Each full type name wraps one of these words, as in `ComputerZoomToolUseBlock` or `ComputerLeftClickDragToolUseBlock`. The union of all seventeen is `ComputerToolUseBlock`.